Months of a doctoral student's protein analyses sit on the lab server where he ran a desktop research app. Access to that app is ending, and he wants the work in his regular Claude account without losing the originals.

His work from the Claude Science desktop app is still stored on the computer or server he used. From that same device, he visits claude.ai/move-claude-science and follows the steps to select which work to add to Claude. On Team and Enterprise plans, an admin may need to set this up first. Adding work uploads a copy to his Claude account, and the originals stay where they are. Because the files live on his own machine or server, he can add his Claude Science app work to Claude even after access to the app ends.